**Questions and answers: extending a Claude API request in TypeScript without beta features**

*Do user profiles require the beta namespace of the TypeScript SDK?*

No. They are non-beta, and the calls hang directly off the client: `client.userProfiles.create(...)`, `client.userProfiles.retrieve(id)` and `client.userProfiles.list()`. To use a profile in a message request, take the returned profile id and send it as `user_profile_id` on `client.messages.create`.

*A user switches my app into a terse mode halfway through a chat. Should I edit the top-level `system` prompt?*

On a model that supports mid-conversation system messages, append an entry with `role: "system"` to `messages` instead. No beta header is involved. The top-level prompt stays byte-for-byte the same, which keeps the cached prefix intact, and the appended instruction has operator authority. Mode switches and injected state are the typical uses. Models without support answer with a 400.

*Where in `messages` may that entry appear?*

Check both neighbours. It has to come after a user message, or after an `assistant` message ending in server-tool use. Then it must be the final entry, or an `assistant` turn must follow it.

| Order of roles | Allowed? |
|---|---|
| user, system | Yes, it follows a user message and is last |
| user, system, assistant | Yes, an `assistant` turn follows it |
| user, system, user | No, it is neither last nor followed by `assistant` |
| system, user | No, it cannot be `messages[0]` |

*How do I give instructions at the very start, then?*

Use the top-level `system` parameter of `client.messages.create`, since a `role: "system"` message is barred from the first position of the array.